Reimbursement risk, growth rates and EBITDA margins get the emphasis in a healthcare peer comparison, with pipeline value, regulatory status and R&D/Revenue added as extra measures. A Software/SaaS comparison instead stresses gross margins above 70%, free cash flow (FCF) margins and Rule of 40, and adds Net Dollar Retention, annual recurring revenue (ARR) and the payback period on customer acquisition cost (CAC). These industry-specific modifications are instructions in Anthropic's comps-analysis skill, which lives in the market-researcher plugin of the financial-services repository.